**Comparison: how fto-triage handles each kind of right**

The `fto-triage` skill in the ip-legal plugin (Anthropic's claude-for-legal repository) gives a first look at patents that could block a product. It analyzes utility patents only. A claim chart, its main tool, compares the product with a patent's independent claims element by element. When a patent on the radar carries a `D`, `RE` or `PP` prefix, the skill tells Claude to flag it and route it out rather than claim-chart it.

| Right | Marker | What the skill says |
|---|---|---|
| Utility patent | None of the three prefixes | In scope for analysis |
| Design patent | `D` | Not analyzed; flagged as a separate workstream and routed to the `infringement-triage` design patent branch and to design patent counsel |
| Reissue patent | `RE` | Treated as a utility patent, with added flags for §252 intervening rights and the recapture rule |
| Plant patent | `PP` | Out of scope; routed to plant-patent counsel |
| Trade dress | The product's appearance is the risk | Cross-flagged as a parallel track |

Design patents stand apart because, according to the skill, their test is entirely different. It is the ordinary observer test under *Egyptian Goddess, Inc. v. Swisa, Inc.*, 543 F.3d 665 (Fed. Cir. 2008) (en banc), which looks at overall ornamental appearance and uses no claim chart.

Trade dress is raised because the same facts about appearance may support a §43(a) product-configuration claim. The skill names two requirements for such a claim: secondary meaning, citing *Wal-Mart Stores, Inc. v. Samara Bros., Inc.*, 529 U.S. 205 (2000), and non-functionality, citing *TrafFix Devices, Inc. v. Marketing Displays, Inc.*, 532 U.S. 23 (2001).